**Q: Does anyone ever see the release notes I attach to a plugin upload, or can I skip writing something readable?**

People do see them. The Claude Enterprise Plugins API keeps `release_notes` as you supplied them with the upload, and claude.ai displays them in the plugin's version history. They also come back on the `plugin_version` object.

That object has one more field beyond those mirroring the plugin's served version: `created_by`, which records who uploaded this particular version. An upload made with an API key looks like this:

```json
{
  "release_notes": "Adds the call-prep command.",
  "created_by": { "type": "api_actor", "api_key_id": "apikey_01Nq9vN6rT2zH7uW4bX5mR8s" }
}
```

Here `api_actor` marks an API upload, and `api_key_id` names the key that made it.